Thirty days of ad data shows where an account stands, and 90 days shows the direction it is moving, so a question about trend calls for both ranges. A TikTok advertiser gets the 30-day file from Ads Manager by opening the Campaign tab and choosing Export. A Google Ads advertiser opens Campaigns, selects last 30 days, clicks the download icon and picks CSV. Exports like these are the common route, treated as the default rather than a fallback by the ad-manager skill in Anthropic's Small Business plugin.